**The `usage` object as a prompt cache report**

`usage` in a Claude Messages API response holds the three numbers that describe prompt cache performance: `cache_creation_input_tokens` for tokens written, `cache_read_input_tokens` for tokens retrieved, and `input_tokens` for tokens that were neither. Streaming requests deliver these numbers in the `message_start` event. In Python, the object can be printed in full:

```python
client = anthropic.Anthropic()

response = client.messages.create(
    model="claude-opus-5-6",
    max_tokens=1024,
    cache_control={"type": "ephemeral"},
    system="You are an AI assistant tasked with analyzing literary works.",
    messages=[{"role": "user", "content": "Analyze the major themes in 'Pride and Prejudice'."}],
)
print(response.usage.model_dump_json())
```